`ant apply`, as used in the docker-memory demo of Anthropic's claude-quickstarts repository, reads one file for each resource. The agent comes from `agents/memory-demo.md`, whose frontmatter is the configuration and whose prose is the system prompt. The environment comes from `environments/self-hosted.yaml` and the memory store from `memory_stores/user-preferences.yaml`. The command shows its plan first and creates all three resources once you approve.